**Someone said the Webull plugin for Claude has a footprint tool for futures, plus one for depth. Can you confirm?**

They are correct on both counts. The Webull plugin, listed in the Claude marketplace on claude.com, includes `get_futures_footprint` and `get_futures_depth`. Two more futures tools accompany them, `get_futures_bars` and `get_futures_instruments`, which makes four named futures tools on the listing. Futures data is also among the subjects that the listing says you can ask about in conversation once your Webull account is connected to Claude, along with options data, real-time quotes and historical price bars.